**Q: To see which workspaces a Claude API service account has, is it just a GET on the same path that adds one?**

Yes. List Workspaces For Service Account, in the Claude API's beta reference, uses the GET method on the path that Add Workspace To Service Account uses with POST:

```
GET /v1/organizations/service_accounts/{service_account_id}/workspaces
```

Replace `{service_account_id}` with the ID of the service account you want to inspect. Although the call is a listing, its authentication rule matches the one for adding: send an OAuth access token with the `org:admin` scope. Admin API keys are not accepted on this endpoint.